# Design note: why MCP tasks left the core protocol

The Model Context Protocol (MCP) `2025-11-25` specification included an experimental `tasks` feature. It worked as an alternate execution mode for three kinds of request: tool calls, elicitation, and sampling. A receiver could return a poll handle and did not have to block until a final result was ready.

SEP-2663, the Tasks Extension proposal created on 2026-04-27, takes that version of tasks out of the core protocol and turns the feature into an official extension. It describes the experimental version as a stopgap that was needed until MCP had an extension mechanism. With extensions formalized, tasks gained a place to incubate and change in response to real-world implementation feedback, free of the release cadence of the core specification. The move is not meant to be permanent. The stated intent is to promote the extension into the core protocol after it has stabilized and been broadly adopted.

The proposal also redesigns the feature. Feedback from implementers since `2025-11-25` was one input. The other was a group of base protocol changes included in the `2026-06-30` specification:

| Proposal | Subject |
| - | - |
| SEP-2260 | Require server requests to be associated with a client request |
| SEP-2322 | Multi Round-Trip Requests |
| SEP-2243 | HTTP header standardization for the Streamable HTTP transport |
| SEP-2567 | Sessionless MCP via explicit state handles |
| SEP-2575 | Make MCP stateless |

SEP-2663 is Final and records the design at acceptance. Later changes are found in the current MCP specification and its changelog.